**Alias or pinned version after a selected-model error**

The right replacement for a model name that Claude Code rejects with "There's an issue with the selected model" depends on where requests go. With a third-party provider, pin a current model version. With the Anthropic API, drop the full versioned ID and let Claude Code resolve a default model, accepting that the model behind it may differ later. The names that do this are aliases, such as `sonnet` or `opus`.